**A few attachments didn't come across**

A lab technician moved his chats and projects from the browser into Claude Desktop. His instrument-calibration project is there with its chats, but several files he had uploaded are missing. All of the missing names end in `.wfm`.

The import skips them on purpose. Claude for Government release 2026.11.05.1 changed imports from Claude for Government Web into Claude Desktop to leave out uploaded files whose names end in `.wfm`, because a network filter may block them. The chats and projects that held those files still import, only without the files.

The technician doesn't need to treat the import as failed, since the project and chats arrived as designed. He should expect any `.wfm` upload to be absent from the imported chats and projects and rely on his original copies of those files.